Windsor.ai's plugin for Claude includes a group of tools named for destinations: `get_destinations`, `get_destination_setup_info`, `get_destination_tasks` and `create_destination_task`. Its tool list in the Claude marketplace also contains `get_current_user`, `get_windsor_login_url`, `get_subscription_url` and `contact_windsor`. These sit alongside data and action tools such as `get_data` and `execute_action`.